`partials/rules/report-only-systems.md` is the rule file that the pre-meeting skill of Claude for Financial Advisors applies to a portfolio system that runs reports but returns no holdings. For performance, drift, gains, fees or flows, Claude is told to run the report for the review period: QTD for a quarterly review, YTD or 1yr for an annual one, the advisor's window for an ad hoc one. If no report can be run or none returns data, the doc states the assets under management (AUM) figure, the custodian's where the custodian is connected, and marks performance, drift, fees and flows "— pending [system] report".